When a Rust program needs to handle Claude's thinking differently from its answer, for example by sending them to different output streams, it walks the response block by block. In the Claude API's Rust SDK (beta), thinking text is in the `thinking` field of a `ContentBlock::Thinking` block, and answer text is in the `text` field of a `ContentBlock::Text` block. Both arrive in `message.content`.

```rust
use anthropic::types::messages::ContentBlock;

for block in &message.content {
    match block {
        ContentBlock::Thinking(block) => eprintln!("{}", block.thinking),
        ContentBlock::Text(block) => println!("{}", block.text),
        _ => {}
    }
}
```